Claude for Manufacturing is a plugin in Anthropic's claude-plugins-official GitHub repository. It contains twelve skills for the work a plant runs on, including quoting make-to-order jobs, writing nonconformances and 8Ds, diagnosing breakdowns and reporting the morning numbers. Its README gives the maintenance status as a reference implementation. The plugin is not actively maintained or monitored, it does not accept contributions, and it is provided as is, without warranty.